**Q: To have five documents reviewed by the same kind of subagent in Claude Managed Agents, I need to define five near-identical agents, right?**

One definition is enough. In a Claude Managed Agents (beta) multiagent session, the agent on the primary thread can call multiple copies of a single subagent. Each copy works in its own session thread, so five copies of a reviewer produce five threads, all associated with one `agent`.

Threads and agents therefore don't map one to one, and code that assumes a single thread per `agent` will mix the copies up. Address a specific copy by its thread ID. The copies are child threads, and a session can have at most 25 of those at a time, with idle ones counting until you archive them.